An engineering manager named Hannah keeps a spreadsheet where teammates are supposed to note every change to a repository's automated review settings. Half the rows are missing.

The Compliance API activity feed (`GET /v1/compliance/activities`) can replace the spreadsheet. It records a `claude_code_review_repository_updated` activity when a Claude Code Review repository configuration is updated. Three fields identify the configuration: `config_id`, `repo_name` and `repo_owner`.

Two optional fields describe the changes Hannah tracks most. `trigger_mode` gives the updated trigger mode, meaning when code review is triggered. `status` gives the status of the repository configuration after the change, either "active" or "disabled". The `status` field is absent when the change did not set a status, so her script should leave its last known status untouched in that case and never read the gap as "disabled".

```
GET /v1/compliance/activities?activity_types[]=claude_code_review_repository_updated
```